**Our Kubernetes key endpoint is public, but it's served on a nonstandard port. Good enough to skip pasting keys into the Claude federation issuer?**

That falls short of the requirement. To validate token signatures without inline keys, Anthropic needs the issuer's JWKS endpoint (where the cluster publishes its signing keys) to be reachable from the public internet over HTTPS on port 443. When your issuer is publicly reachable in that way, choose discovery for the Workload Identity Federation issuer on Claude Platform:

```json
"jwks": {"type": "discovery"}
```

If you can't meet those conditions, register the keys in `inline` mode. Fetch them from inside the cluster with `kubectl get --raw /openid/v1/jwks`, and update them yourself when the cluster rotates its service account signing key.